Rewording the system prompt mid-conversation, altering a tool definition, or trimming an old message can all make Claude Sonnet 5.6 reject the next Messages API request. The trigger is a returned thinking block: nothing that precedes it may differ from before. With default settings, a mismatch produces a 400 error saying the block is "bound to a different conversation". The mechanism behind this rejection is called the prefix check.